**Q: Sales tax in the stub plugin for Claude: which tools?**

Four of the tools on the Claude marketplace listing for stub, an accounting plugin, have sales tax in their names:

- `add_document_item_salestax`
- `add_entity_salestax`
- `add_entity_salestaxes`
- `add_salestax_to_entities`

All four start with `add_`, and all write "salestax" as a single word with no underscore between "sales" and "tax". Two of the names are easy to confuse, since `add_entity_salestax` and `add_entity_salestaxes` differ only in the plural ending, yet they appear as separate tools. One name refers to a document item, and the other three refer to an entity or entities.